**Q: How do the "or earlier" step groups work for a Claude Fable 5.2 migration, and what's in the smallest one? We have apps on Claude Opus 4.7 and Claude Opus 4.1.**

The groups stack. There are four, for Claude Opus 4.7, 4.6, 4.5 and 4.1 "or earlier", and you apply each one that includes your current model. Your Claude Opus 4.7 app needs only the first, while the Claude Opus 4.1 app needs all four. These come on top of the steps for moving from Claude Opus 4.8 and Claude Opus 5.

The 4.7-or-earlier group, which both apps share, has two items. Drop any context-window beta header. And if your code rewrites the message history to change instructions, stop rebuilding it and send a mid-conversation system message instead.